**Q: One config entry with `enabled: false` on search should cut off all web access for my Claude Managed Agents agent, right? (PHP)**

No, that entry covers `web_search` alone. The agent toolset treats `web_fetch` and `web_search` as separate tools, and the PHP SDK gives each its own config class: `BetaManagedAgentsWebFetchToolConfigParams` for fetching and `BetaManagedAgentsWebSearchToolConfigParams` for searching. To turn both off, put two entries in the toolset's `configs` array:

```php
BetaManagedAgentsAgentToolset20260401Params::with(
    configs: [
        BetaManagedAgentsWebFetchToolConfigParams::with(enabled: false),
        BetaManagedAgentsWebSearchToolConfigParams::with(enabled: false),
    ],
)
```

These classes are in the `Anthropic\Beta\Agents` namespace, and this form of `::with()` assumes PHP SDK 1.0.0 or later. Enable either tool only when the job as described needs the web.